**Showing where a standard goes next**

One or two standard codes are how a math check from Anthropic's `k12-check-for-understanding` skill points ahead. Claude picks the most relevant forward-progression standards, the ones further along the progression from the standard being checked, and names them by code. They go in the closing row of the six-row meta block that describes the check, and that row is labeled `Leads to`. The `k12-teacher-skills` GitHub repository specifies this in the skill's math reference file, `references/math.md`.